**`Anthropic\GoogleCloud\Client` (beta)**

`Anthropic\GoogleCloud\Client` is the Anthropic PHP SDK's client for Claude Models on Google Cloud (Anthropic managed). The client is in beta and requires `google/auth` as a soft dependency. Its constructor accepts the workspace as a named argument:

```php
// $workspaceId holds your workspace ID
$client = new Anthropic\GoogleCloud\Client(workspaceId: $workspaceId);
```

As an alternative to that argument, set the `ANTHROPIC_GOOGLE_CLOUD_WORKSPACE_ID` environment variable.